`system-prompt-design.md`, a reference in the agent-development skill of Anthropic's plugin-dev toolkit for Claude Code, supplies system prompt templates for different types of agent and numbers them as patterns. Pattern 1, Analysis Agents, is for agents that analyze code, PRs (pull requests) or documentation. Pattern 2, Generation Agents, is for agents that create code, tests or documentation. Pattern 3, Validation Agents, is for agents that validate, check or verify.